**What are my options for creating a scheduled deployment in Claude Managed Agents, and which work on an older install?**

A deployment is part of setup, and three routes create one:

1. `ant apply` with `deployments/<name>.md`, which names the agent and environment by path (a reused environment by its `env_...` ID).
2. The SDK's `deployments.create()` with `schedule`, `initial_events` and `async_tools`, once the agent and environment IDs exist.
3. Raw HTTP to `POST /v1/deployments` with the `managed-agents-2026-04-01` beta header.

Deployments are newer than the rest of Managed Agents, so an installed CLI or SDK may lack them. Check the CLI with `ant beta:deployments --help` and the Python SDK with `hasattr(client.beta, "deployments")`. If support is missing, use raw HTTP and leave an upgrade note marking what later simplifies to SDK calls.